**`/diff` in Claude Code**

`/diff` toggles a diff panel that Claude Code 2.1.260 (September 3, 2026) added for fullscreen mode. The panel opened beside the conversation and showed uncommitted changes while Claude was editing, which put the edits and the conversation on screen together. The same command both showed and hid the panel:

```
/diff
```

Running `claude --version` reports the installed version of Claude Code.